**Skills and plugins in Claude Tag**

A skill, in Claude Tag, is a set of instructions that teaches Claude how to use a specific tool or follow a specific process. One skill might explain which Datadog endpoints answer which questions, and another might hold an organization's incident-response runbook. A plugin is the larger unit: it bundles one or more skills together. Skills for Claude Tag are written in the same skills format that Claude Code uses.